A platform engineer at a logistics company is about to add a command-line tool to her team's build machines. Her lead asks two questions first: who looks after this software, and how do they treat outsiders who find flaws in it?

The tool is `ant`, the official CLI for the Claude Platform, and the answers are in the security policy (SECURITY.md) of its GitHub repository, anthropics/anthropic-cli. The policy names Anthropic as the maintainer. It states Anthropic's position in one sentence: "The security of our systems and user data is Anthropic’s top priority." On outside reports, Anthropic says it appreciates the work of security researchers who act in good faith in identifying and reporting potential vulnerabilities.

She can tell her lead that Anthropic maintains `ant`, and pass on the other two points as Anthropic's own statements about its priorities and its view of good-faith research.